Teams that use Claude on Amazon Bedrock or through Claude Models on Google Cloud (Google managed) do not have the Batch API on those platforms. This matters for one Claude Academy lesson, "Evals in production," where the Batch API is used. The lesson is part of "Introduction to Evals," a course on testing a prompt against your own cases, and the course's code is written to call the Claude API.